**I'm new to this. I gave Claude's token counter a link to a picture and got an error. Same thing with a PDF I referenced as a file. What am I doing wrong?**

The problem is the source type. In a Claude API request, an `image` or `document` content block has a source that says where its data comes from. The token counting endpoint (`messages/count_tokens`) answers with an `invalid_request_error` when that source is of type `url` or `file`, even though the Messages API accepts both.

The fix is to embed the data: encode the image or PDF as base64 and send it that way. An image source then looks like this in Python, where `image_data` holds the encoded string:

```python
{"type": "base64", "media_type": "image/jpeg", "data": image_data}
```